# Retiring a Hand-Written Fan-Out Layer: Migration Notes for Claude Managed Agents

An application that compares supplier catalogs splits the job in its own code, starts workers and merges results. A multiagent session in Claude Managed Agents (beta) takes over that role: a coordinator agent delegates to other agents inside one session.

**Confirm the fit.** Multiagent replaces a long single-threaded loop when the job breaks into independent pieces, such as many files or records or several sources to research, or when one piece requires so much reading that it would fill the agent's context. Separate catalogs meet the first condition.

**Delete the orchestration.** The coordinator gets delegation tools automatically and chooses when to use them. The client creates one session and reads one stream.

**Leave headers alone.** The SDK sends `managed-agents-2026-04-01` on every `client.beta.agents.*` and `client.beta.sessions.*` call, and multiagent needs nothing further.

**Enable dynamic workflows.** A roster is the list of agents the coordinator may delegate to. A workflow run handles very many pieces, such as hundreds of documents, better than a roster, so enable both and state in `system` when a run should start. In the Python SDK:

```python
agent = client.beta.agents.create(
    name="Catalog comparer",
    model="claude-opus-5-6",
    system="You compare supplier catalogs. Delegate each catalog to a copy of yourself, then verify and combine the reports. When a request needs dozens of catalogs read, start a workflow run that reads them in parallel.",
    tools=[{"type": "agent_toolset_20260401",
            "default_config": {"permission_policy": {"type": "auto"}},
            "configs": [{"name": n, "enabled": True} for n in ("web_fetch", "web_search")]}],
    multiagent={"type": "multiagent_20261001",
                "subagents": {"type": "enabled", "predefined_agents": [{"type": "self"}]},
                "workflows": {"type": "enabled"}},
)

session = client.beta.sessions.create(
    agent=agent.id, environment_id=env.id, async_tools={"type": "enabled"},
    budget={"type": "limit", "max_list_cost": {"amount": "2500", "currency": "USD"}},
)
```

Here `env` is an environment created earlier. The budget amount is in cents, so `"2500"` caps the session at $25.00, workflow runs included.